An English department chair verified her school email, learned that her account now sits on a free Claude for Teams plan, and went looking for a button to add six colleagues. She can't find one, and nothing is broken. Individual Claude for Teachers accounts have several Team plan features switched off.

Member invitations and management are absent, as are roles and permissions. She also won't see billing and seat purchasing, SSO (single sign-on) and domain capture, spend controls, usage credits, or premium seats.

Her colleagues have two ways in. Each can verify individually with a school email, or an authorized administrator can set up a free Claude Enterprise organization for the school or district, where admins manage members and roles. Questions about the disabled features go to Anthropic's Support team.